**Q: Does Pressmaster send everything to a single Claude model?**

It does not, according to Anthropic's case study on the thought leadership startup. Pressmaster described a split-model approach that assigned work to two Claude models by type of task. Claude Sonnet 4.6 handled the bulk of content generation and reasoning. Claude Opus 4.6 took on the heavier reasoning tasks: research agents, workflows that combine multiple datasets, and anything where structured analysis under complexity was the constraint. CEO and co-founder Raoul Plickat tied the choice of Claude Sonnet 4.6 for most generation to its balance of quality, speed and cost efficiency.